**Our ex-admin probably still has an Admin API key secret in her notes somewhere. How do I make it useless without breaking our sync jobs?**

Rotate the keys. Removing her from your Claude Enterprise organization doesn't solve this, because a key's secret still works for anyone who has a copy. For the Admin API keys she created:

1. Create replacement keys.
2. Switch your integrations, including those sync jobs, to the replacements.
3. Delete the old keys.

You can delete keys in either of two places. In claude.ai, use the **Keys** section of the API settings page, listed as **API** under **Organization settings** (https://claude.ai/admin-settings/api-access). The other is the API keys page of admin.claude.com (https://admin.claude.com/api-keys).